**Can I list Compliance API chats by project alone, with only `project_ids[]`?**

No. On `GET /v1/compliance/apps/chats`, the `project_ids[]` filter has to be accompanied by one or more `user_ids[]` values. A request for a project's chats therefore names both a user and the project:

```http
GET /v1/compliance/apps/chats?user_ids[]={user_id}&project_ids[]={project_id}
```

If you have the project ID but no user IDs, enumerate them through List organization users and pass them in `user_ids[]`. This comes up when clearing out a classic project, since the Compliance API refuses to delete one with a 409 while chats are still attached, and you need the chat IDs to remove them.